**The Lightspeed Claude Code webinar has actual demos of subagents and hooks, correct?**

Correct. Anthropic's on-demand webinar "Claude Code Best Practices: Power User Insights from Lightspeed Portfolio Companies" includes live demonstrations of subagents, hooks and advanced workflows in Claude Code. Anthropic's description of the webinar says that top technical leaders use these to "10x their productivity." The 10x figure is the description's own claim about those leaders. Among the things viewers will learn, the description also lists real implementations of subagents, hooks and multi-agent workflows from power users.